A comic-book lettering service is designing a settings form so that team leads can cap model usage in their own workspaces. The designer needs the full menu of caps to offer.

For a `model_group`, a set of models that share limits, the Set Workspace Rate Limits endpoint in Claude Platform's Rate Limits API can set these limiter types:

* Requests: `requests_per_minute`
* Tokens per minute: `input_tokens_per_minute`, `output_tokens_per_minute`, `input_tokens_per_minute_cache_aware`, and `tokens_per_minute`
* Tokens per day: `tokens_per_day`

The form's backend sends a `limits` array in which each entry names a different type:

```json
{"limits": [{"type": "tokens_per_day", "value": 3000000}]}
```

An integer of zero or more sets the override, and `null` clears it. Fast mode types are also accepted where the list endpoints show them for the organization. The backend needs Admin API credentials, and setting limits is not available on Claude Platform on AWS.